`interleaved-thinking-2025-05-14` is accepted with any model on five platforms: the Claude API, Amazon Bedrock (`bedrock-mantle`), Claude Platform on AWS, Claude Models on Google Cloud (Anthropic managed), and Claude Models on Google Cloud (Google managed). The beta turns on thinking between tool calls for extended thinking, the deprecated `"enabled"` thinking type. When the chosen model gets nothing from it, as with Claude Opus 4.6 or a model that rejects `"enabled"`, these platforms ignore it.